**Q: On Claude Models on Google Cloud (Google managed), are "regional" and "multi-region" two words for the same thing?**

They're separate endpoint types. A multi-region endpoint routes requests dynamically within a geographic area. It is offered next to the global endpoint starting with Claude Sonnet 4.5, Claude Haiku 4.5, and Claude Opus 4.5. Regional endpoints cover a different set of models: Claude Sonnet 4.6 and earlier.

What the two share is the price adjustment. On Claude Models on Google Cloud (Google managed), multi-region and regional endpoints both include a 10 percent premium over global endpoints, so switching from one of them to the other doesn't avoid it.